**Pinning a version of the Claude API library for Go**

A team that wants a specific release of the Go library for the Claude API, added as an explicit dependency, appends the version to the path after an `@` sign. For release v2.27.0, the suffix is `@v2.27.0`, placed right after `/v2`, with the whole argument in single quotes. Running this in a project on Go 1.25+ installs v2.27.0 of the Anthropic SDK for Go:

```sh
go get -u 'github.com/anthropics/anthropic-sdk-go/v2@v2.27.0'
```